**An Access Transparency log check that stops short**

Some checks of the transparency log (beta) end unfinished. Retries run out against network errors, rate limits or server errors, a response is unexpected, or writing the state file or `--save` file fails. In `events FILE`, the wait can also end before any published checkpoint covers an event's index. The remedy is another attempt, and progress made by `run` is kept in the state file. Escalation is due if the condition keeps recurring after an earlier successful run. Anthropic's `axt-verify` marks this outcome with exit status `3`.